The example datetime agent in Claude Academy's course on Claude with Google Cloud's Vertex AI gives Claude three tools:

- `get_current_datetime` returns the current date and time.
- `add_duration_to_datetime` adds time to a given date.
- `set_reminder` creates a reminder for a specific time.

Each tool is simple by itself. The example relies on Claude's ability to combine the three to handle a diverse range of user requests.